# Stream idle timeout in Claude Desktop on 3P

Claude Desktop on third-party (3P) can send its model requests to an LLM gateway that your organization hosts. Responses stream back through the gateway, and a stream can stay open for a while without model output. The configuration key `inferenceStreamIdleTimeoutSec`, labeled **Stream idle timeout**, sets how many extra seconds the app waits for model output on a streaming response that is sending only keep-alive pings. It applies to the gateway provider only.

The key has been available since version 1.44121.1. It takes an integer from 300 to 1,800, and the default is 300.

## How the wait is measured

A keep-alive ping is either an SSE (server-sent events) `ping` event or a comment line that begins with `:`. Whether the gateway sends pings changes what the number means.

| What the gateway sends | What the app does |
|---|---|
| Pings, but no model output | The session waits at least about five minutes, then the configured seconds more. |
| No pings | Each attempt fails a minute or so after the configured seconds of silence. |
| No response headers | The attempt fails after 15 minutes at most. |

With pings, the value is added on top of a base wait. Without them, the value roughly marks how much silence an attempt survives.

## The Code tab ceiling

The upper part of the range does not help everywhere. Sixteen minutes of silence ends a session on the Code tab, so raising the key above 900 has no further effect on that tab, although values up to 1,800 are valid.